`leftArrowOpensAgents` can turn off the `←` shortcut in Claude Code, the one that backgrounds the session and opens agent view. It is a global config key, part of the short group that Claude Code keeps in `~/.claude.json`. That location differs from the settings files used for most keys, so it does not go in `~/.claude/settings.json`, `.claude/settings.json`, or `.claude/settings.local.json`.